# Questions and answers: AWS CLI profiles and refused calls to Claude in Amazon Bedrock

**What does `aws configure sso` ask for?**
It builds a profile, a saved set of sign-in settings for IAM Identity Center. It asks for a short session name (`my-sso` works), the start URL, the Region hosting IAM Identity Center, and registration scopes, where the answer is `sso:account:access`. After a browser sign-in, it lists accounts and then roles to choose from.

**Why name the profile `default`?**
A CLI command that names no profile uses the default one, so `aws sso login` and similar commands work as typed. A matching setup for a client in US East (N. Virginia) gives the profile the Region `us-east-1` and the output format `json`.

**How can I tell which account I'm calling Claude from?**
Run this:

```bash
aws sts get-caller-identity
```

The `Account` value is the AWS account ID, and `Arn` is the full name of the signed-in role. Since Claude in Amazon Bedrock usage is billed through AWS, both should match what the admin named.

**I picked the wrong role. What now?**
Run `aws configure sso` a second time and choose the right account and role.

**The account and role are right, yet the Python SDK raises `PermissionDeniedError`. Why?**
That error is status 403: these credentials may not make this request. Begin with `aws sso login`, as the sign-in may have lapsed. If that fails, have the admin verify the role's permissions and the account's AWS Marketplace setup. On the account's first call to a model such as Claude Sonnet 5, give it 2 minutes once permissions are set, because calls may be refused during the up to 2 minutes the subscription takes.